**My Claude Code plugin loads in place, so I assumed I could point a component in `plugin.json` at `../shared-utils`. Instead I get `path escapes plugin directory`. Isn't that rule only for cached plugins?**

The rule covers both. Claude Code rejects any component path that resolves outside the plugin root, whether the plugin loads in place or from a cached copy, and whether the path is declared in `plugin.json` or in a marketplace entry.

A path written to point outside, like `../shared-utils`, is rejected. So is a symlink that leads out of the plugin, with one exception: links between plugins within a single marketplace are allowed.

The error doesn't block the whole plugin. Claude Code still loads it, minus the component whose path was rejected.